**Memo to the planning group: what to confirm before committing to self-hosted Managed Agents workers**

You asked which conditions apply if we deploy our own workers for Claude Managed Agents, meaning processes on our side that claim work items from a queue and run sessions' tool calls. There are four.

*Release stage and platform.* Deploying self-hosted workers is a beta capability on both the Claude API and Claude Platform on AWS. The beta header is `managed-agents-2026-04-01`.

*Model.* The supported list includes `claude-fable-5-2`, `claude-mythos-5-2`, `claude-opus-5-6`, `claude-sonnet-5-6` and `claude-haiku-5-5`. It also includes `claude-opus-4-8`, `claude-sonnet-4-6`, `claude-haiku-4-5-20251001` and `claude-opus-4-5-20251101`, among others, so an agent already built on one of those IDs needs no model change.

*Engineering effort.* Three kinds of worker exist. Two are provided: the `ant` CLI worker and the SDK workers for Python, TypeScript and Go. The third is one we write ourselves against the Environments Work endpoints, which gives us more control and makes our code responsible for what the SDK workers otherwise do. The platform can settle this for us. If we use Claude Models on Google Cloud (Anthropic managed), we implement our own worker instead of running the CLI or SDK one, and the estimate should include that work.

*Data retention.* Sessions are stateful resources, and their transcripts persist until we delete them. Managed Agents is not eligible for zero data retention (ZDR), apart from self-hosted Managed Agents under Legacy ZDR. Self-hosting alone is not the exception, since it also depends on Legacy ZDR.

Please send me the intended platform and model ID so I can size the work.